**Hi all, I see a `storage` section next to `cmek` in the data controls response. What does it control, and which requests fall under it?**

That is the customer-owned storage control in Google-managed project data controls, the Claude API beta object for Claude on Google Cloud's Agent Platform. It describes your own Cloud Storage bucket as set for each region. Its `type` is `disabled` when the control is off with no buckets, or `enabled` when at least one region has a bucket.

The control covers the project's requests that name no user profile. It also covers requests naming a user profile that lacks its own bucket for the project. To read it, send `google-managed-data-controls-2026-09-01` in the `anthropic-beta` header.